Every month, a web manager responsible for several nonprofit sites reopens Anthropic's help page on web crawling and compares it by eye with a saved copy. She configured each site's robots.txt, the file of rules for crawlers, around ClaudeBot, Claude-User and Claude-SearchBot, and she does not want to miss a change in how those Anthropic robots are described or blocked.

A notification option can take over much of that chore. The Claude Help Center article on Anthropic's web crawling, which explains the three bots and how site owners can block them, links to a form near its end. She clicks the link and completes the form to be notified of substantial changes to that article. The notices are for substantial changes, so she should not count on one for every small edit.